**Nightly runs with no code standing by to launch them**

Say a repository's dependency report has to be regenerated every night by an agent in Claude Managed Agents. Writing code that creates a session and sends a kickoff event each evening is unnecessary. The platform can open a new session on its own whenever the scheduled time arrives. To arrange that, call `deployments.create()` and pass two things: the `schedule` that controls the firings and the `initial_events`. The result is called a deployment, and it takes the place of the per-session kickoff.